# Authenticating to Zoom Scribe in the Fast Mode Node Example

The Zoom plugin, kept in the partner-built section of Anthropic's knowledge-work-plugins GitHub repository, has a scribe skill that includes a "Fast Mode Node Example". This example is a minimal Node.js backend proxy for synchronous transcription, written with three packages: `express`, `multer` and `jsrsasign`. The last of these handles authentication.

Every call that the proxy makes to Zoom carries a JSON Web Token (JWT), a signed token made of a header and a payload. One function produces it:

```js
import { KJUR } from 'jsrsasign';

function generateJWT() {
  const iat = Math.round(Date.now() / 1000) - 30;
  const exp = iat + 60 * 60;
  return KJUR.jws.JWS.sign(
    'HS256',
    JSON.stringify({ alg: 'HS256', typ: 'JWT' }),
    JSON.stringify({ iss: process.env.ZOOM_API_KEY, iat, exp }),
    process.env.ZOOM_API_SECRET,
  );
}
```

Two environment variables play different roles here. `ZOOM_API_KEY` goes into the payload as the issuer claim, `iss`, while `ZOOM_API_SECRET` is the key that signs the token. The signing algorithm is HS256, and the signing call is `KJUR.jws.JWS.sign`.

Two time claims complete the payload. The issued-at claim, `iat`, is the current Unix time in seconds with 30 subtracted. The expiry claim, `exp`, is `iat` plus 60 * 60 seconds, which is one hour. The proxy does not keep a token for that hour: its route handler calls `generateJWT()` afresh on each request.

The finished token travels in the header `Authorization: Bearer <token>` on a POST to the Zoom Scribe endpoint for synchronous transcription, `https://api.zoom.us/v2/aiservices/scribe/transcribe`.